The founder of a small tour-guide audio app told the developer to keep the scriptwriting agent cheap. The developer wrote a minimal multi-agent setting, assuming that anything unmentioned stays off.

In Claude Managed Agents (beta), that assumption fails for the `multiagent_20261001` type. On create, each omitted member of the block takes its default: `workflows` enabled, `subagents` enabled and `advisor` disabled. So `{"type": "multiagent_20261001"}` alone gives an agent that can delegate to other agents (`subagents`) and can start background runs of many agents (`workflows`), but has no model to consult mid-turn (`advisor`).

Since every agent in a workflow run uses tokens, the cost-conscious version turns workflows off explicitly:

```json
{"type": "multiagent_20261001", "workflows": {"type": "disabled"}}
```

An advisor, if wanted, must be written in as `advisor: {"type": "enabled", "model": ...}`. Amazon Bedrock accepts only the `coordinator` type.